Two requests reach a general counsel on the same morning: a change of registered office and the purchase of a competitor's assets. She wants to know whether Claude will treat them alike.

It is told not to. The written-consent skill in the corporate-legal plugin of Anthropic's claude-for-legal repository, which drafts board approvals adopted without a meeting, classifies each action before it searches for precedent, meaning an earlier consent to adapt. There are two categories:

- "Routine — direct precedent likely"
- "Review flag — major one-off, outside counsel prudent"

The registered office change is listed as routine, and the asset purchase falls under the review flag as an M&A transaction. The order matters because a review-flag action triggers an outside counsel warning, and Claude asks whether to proceed before drafting.